The Annotation Tools example belongs to the cobrowse-sdk skill of the partner-built Zoom plugin, a Claude plugin for planning, building and debugging Zoom integrations kept in the GitHub repository anthropics/knowledge-work-plugins. Its file path is `partner-built/zoom-plugin/skills/cobrowse-sdk/examples/annotations.md`. The example gives one instruction: enable annotation settings while the Cobrowse SDK is being initialized, which allows drawing and highlighting. It contains no code of its own and points readers to the official Features and API pages for more.